**Q: brief-section-drafter: where does it get our case theory and style?**

From a configuration file. The first step of the brief-section-drafter skill, part of the litigation-legal plugin in Anthropic's claude-for-legal repository, tells Claude to load the case theory and house style from this path:

```
~/.claude/plugins/config/claude-for-legal/litigation-legal/CLAUDE.md
```

The skill then has Claude draft in the house format, tone and citation style, keeping the text consistent with the theory. The output is a draft section, and the skill requires it to flag every place where a fact or a cite needs verification.